**Reporting inference and login failures through Claude apps gateway**

When a model request through Claude apps gateway fails, the report names the requested model, lists the configured upstreams, and attaches the audit log for that request. A failed login needs the audit log covering the same period and a debug file from Claude Code. Redact both files before sharing them publicly, since developer identities appear in the audit log and the debug file captures the machine's hook and MCP server output. To create the debug file, the developer reproduces the failure after starting Claude Code this way:

```bash
claude --debug-file ./claude-debug.txt
```